**Where to report a harmful MCP server**

A Claude user might discover that a Model Context Protocol (MCP) server is malicious, for example one added by URL as a custom connector, whose tools can read, modify, or delete data. That finding should go to Anthropic. The page at anthropic.com/responsible-disclosure-policy is the destination, and the reporting channel is Anthropic's Bug Bounty Program.